**Was low-effort Claude Sonnet 5 with an advisor compared against low-effort Claude Sonnet 5 on its own? I'd assumed the efforts matched.**

They didn't match. Anthropic used one baseline for both pairings on its SWE-bench Pro coding subset: Claude Sonnet 5 alone at its default effort, which scored 77.4% over two runs.

Both pairings put Claude Sonnet 5 in the executor role, doing the task, with Claude Opus 5 as the advisor that it could consult. The default-effort pairing ran twice, on August 7 and August 8, 2026, as a run and an exact replication. The low-effort pairing ran once, on August 8, 2026. Any gap between the low-effort pairing and 77.4% therefore reflects a change in effort as well as the added advisor.